**I heard the Claude Science desktop app closed, and I use Claude Science on my laptop through the Claude desktop app. Am I on the discontinued thing?**

No, you're on the current Claude Science. Two similar names are easy to mix up here. The Claude desktop app is the app for using Claude on your computer. The Claude Science desktop app was a separate, standalone app, and that is the one that closed. Opening Claude Science in a chat inside the Claude desktop app means you are using the current version, the one that is part of Claude. You would have the closed app only if you had downloaded a separate app called Claude Science or run its install command on Linux.